**Pre-merge checklist: loop bodies that alter tool results in Ruby and PHP**

Use this list before shipping code that adds `cache_control`, the prompt caching marker, to tool results in the Claude SDK tool runner (beta). The runner executes tools for Claude and appends each `tool_result` block to the conversation. Ruby code edits that block after the append, while PHP code replaces the append.

**Ruby SDK**

- The loop calls `runner.next_message` and stops when it returns nil or when `message.stop_reason != :tool_use`.
- The results are read from `runner.params[:messages].last`, since no hook returns them. They are there once `next_message` has returned.
- The edit happens before the next request goes out to Claude.
- The entry is checked first: its `:role` is `:user` and its `:content` is an Array.
- Only blocks whose `:type` is `:tool_result` are changed:

```ruby
block[:cache_control] = {type: "ephemeral"}
```

**PHP SDK**

- The code iterates with `foreach ($runner as $message)` and looks through `$message->content` for instances of `\Anthropic\Beta\Messages\BetaToolUseBlock`.
- Each such `$block` adds one entry, with `$searchDocuments` being the tool given to the runner:

```php
$toolResults[] = [
    'type' => 'tool_result',
    'tool_use_id' => $block->id,
    'content' => $searchDocuments->run($block->input),
    'cache_control' => ['type' => 'ephemeral'],
];
```

- The assistant turn and the results are pushed together, and only when the turn contained tool calls:

```php
if ($toolResults !== []) {
    $runner->pushMessages(
        ['role' => 'assistant', 'content' => $message->content],
        ['role' => 'user', 'content' => $toolResults],
    );
}
```

- A turn without a tool call pushes nothing, which leaves the state alone and lets the loop exit.

**Rust SDK**

- Neither pattern carries over to Rust. That SDK does not include a tool runner, so Rust code goes through the manual tool-use loop.